In an auto-parts catalog tool, every worker's log opens with an instruction whose sender name is blank. The developer also splits that instruction on "Part number:" to label the worker, and the split sometimes finds nothing.

These workers are threads of a workflow run in Claude Managed Agents (beta). A workflow is a program that the primary thread's agent writes and the server runs. On each run thread, the first `agent.thread_message_received` event is the prompt that the workflow wrote. Its `from_session_thread_id` holds the primary thread's ID, and the API doesn't set `from_agent_name` on it, so the blank sender is expected and the log needs a fallback label.

The splitting should go. The API doesn't guarantee the prompt's text, so client code should not parse it. Workers can be identified by the `session_thread_id` and `workflow_run_id` on `session.thread_created`, which arrives on the primary stream.